**Decision Guide: Matching a Claude Feature or Setting to Its Privacy Article**

Some questions from Anthropic's commercial customers concern one feature, setting or message and not the organization's data as a whole. The Anthropic Privacy Center (privacy.claude.com) answers these in individual articles within its Commercial Customers collection, which is written for the API, the Console, and the Team and Enterprise plans.

**If the question is about Computer use,** read "What personal data will be processed by Computer use?" It covers the personal data that this feature processes.

**If the question is about dictation on a phone,** read "What Personal data is collected when using dictation on the Claude Mobile Apps?" Its subject is dictation in the Claude Mobile Apps specifically.

**If the question is about where team members are,** read "Does Claude use my team members' location?"

**If the organization is on an Enterprise plan and wants to adjust retention,** read "Configure custom data retention controls for Enterprise plans". Claude Enterprise plans have custom data retention controls that can be configured, and this article documents them.

**If the question is about usage analysis,** the name to look for is Clio. Clio analyzes usage patterns while keeping user data protected, and "How does Clio analyze usage patterns while protecting user data?" explains the way it does this.

**If an error reads "Output blocked by content filtering policy",** the cause is explained in "Why am I receiving an 'Output blocked by content filtering policy' error?" Commercial customers can receive this message, and the article is dedicated to it.